**Why didn't Carta Healthcare just rely on standard hospital data integrations?**

Carta considered them too fragile. Andrew Crowder, Vice President of Engineering and CISO at Carta Healthcare, explained the reasoning in Anthropic's case study on the company. He called hospital information systems very complex and said traditional data extraction and integration workflows inside hospitals "are notoriously brittle, vary widely from system to system, and often break when electronic medical records are upgraded." Carta wanted something insulated from those inconsistencies. In Crowder's words, "We needed an approach that insulated us from these inconsistencies and allowed us to deliver value without being tied to fragile, site-specific processes."